**Removing a single user profile from the Claude API**

To get rid of one user profile on the Claude API, a developer sends an HTTP `DELETE` request whose URL ends in that profile's `uprof_` identifier. The route is `/v1/user_profiles/{user_profile_id}`, and the operation is named Delete User Profile. For the profile `uprof_011CZkZCu8hGbp5mYRQgUmz9`, once the application no longer sends that ID, the request line reads:

```
DELETE /v1/user_profiles/uprof_011CZkZCu8hGbp5mYRQgUmz9
```